For a greenhouse-automation coding agent, the developer wants the planning model's notes to stay within 100 words. He asked for exactly 100, some notes came back longer, and he is now writing code to compose a fresh reminder on every turn.

The agent uses the Claude advisor tool (beta, header `advisor-tool-2026-03-01`), in which an executor model consults a stronger advisor model. A word count requested in the prompt is a soft constraint that the advisor can overshoot. Asking for roughly 80 percent of the true ceiling leaves room for that, so 100 words becomes a request for 80 in the user message:

```text
(Advisor: please keep your guidance under 80 words. I need a focused starting point, not a comprehensive plan.)
```

His agent framework can prefix this line once and keep it in place. For a guaranteed bound, `max_tokens` goes on the Messages API tool definition.